A team building a contract-review tool wants its workspace's data to land in a bucket it owns. Their setup script names a bucket for two purposes in one call, the call comes back with a 400 error about the transcripts part, and afterward nothing at all is connected.

The script uses the Admin API attach request for customer-owned storage, part of Enterprise Frontier Safeguards (in beta) on Claude Platform. That request can carry both `safeguards_storage` and `transcripts_storage`. A failed check changes nothing, so when the bucket in `transcripts_storage` is refused, the `safeguards_storage` in the same request isn't attached either.

Whichever check refused the transcripts bucket, the team can send the same request again with `transcripts_storage` left out. If Anthropic accepts that shorter request, only `safeguards_storage` is attached to the workspace. The cause of the original refusal can then be handled separately.